A scheduled deployment in self-hosted Claude Managed Agents runs an agent at set times, so recurring work gets done without a person starting it. Each time the schedule comes due, the self-hosted server opens a new session for that run. The feature suits jobs that repeat, a nightly report being a typical case, and it suits teams that want agents on a schedule but prefer not to maintain their own scheduler.